A journalist writing about AI and developer output wants one concrete case where a single model release changed how much work a team finished. Cognition, the company behind the AI software engineer Devin, offers one. CEO Scott Wu told Anthropic that when Claude Sonnet 3.6 came out in 2024, it produced the biggest leap Cognition had seen in its internal benchmark score, from the evals Cognition uses to test models on software engineering. Cognition started using Claude Sonnet 3.6 internally, and merged PRs (pull requests accepted into the codebase) per week rose 3.5x. Wu's explanation was that "there were just so many more tasks you could start to work with that model on." The figure is Cognition's own and describes its internal use.